Delegating to subagents, running a dynamic workflow and asking an advisor model for guidance are all parts of multiagent orchestration in Claude Managed Agents (beta). They share a data handling status with every other sub-feature of the product, so turning one of them on or off doesn't alter it. That status is "Not eligible" for HIPAA.